A product owner has just connected TestDino to her AI agent and isn't sure what she can ask about exploratory testing sessions. She would like a few sample phrasings before trying her own.

The testdino-sessions skill, in the TestDino plugin of the anthropics/claude-plugins-community GitHub repository, lists four good requests:

- list exploratory sessions in a project
- create an exploratory session for auth regression
- assign a session to alice@example.com
- update session state to under review

These line up with the skill's tools. Listing is done with `list_sessions`, and a new session comes from `create_session`. Assigning a session and changing its state are session changes, which `update_session` covers for an existing session. The assignment example uses an email address because `assigneeUserId` accepts either a user ID or an email address.